Chloe develops on Windows inside WSL and turned on sandboxing for her agent's commands. She wants to know when the sandbox fails to come up on her machine or on the team's Linux servers, and she isn't sure where such a notice would appear.

Release 0.3.341 of the Claude Agent SDK for TypeScript added a warning for this case: the sandbox is turned on but can't start on Linux or WSL. Where the warning lands depends on the output format. With `stream-json` output, it arrives as a message in the conversation. Otherwise, it is a line on stderr.

For her app that reads `stream-json`, Chloe watches the conversation messages. For scripts that use another output format, she captures stderr so that the line isn't thrown away.